A tool on an MCP server may need to produce human-readable text on one call and machine-readable data on another. Anthropic's mcp-builder skill, in the anthropics/skills repository, recommends supporting both for flexibility in its Python MCP server guide. The caller picks 'markdown' for human-readable output or 'json' for machine-readable output, and Markdown applies when nothing is chosen. The choice travels in the `response_format` field of the tool's Pydantic input model, typed with the enum `ResponseFormat`.

```python
class ResponseFormat(str, Enum):
    '''Output format for tool responses.'''
    MARKDOWN = "markdown"
    JSON = "json"
```

The field is declared with `default=ResponseFormat.MARKDOWN`.